A beekeeping cooperative keeps separate long-lived notes for each of its eleven apiaries. The developer of its advisory agent plans to load each apiary's notes the moment a member mentions it in conversation.

Two limits in Claude Managed Agents rule out that plan. The notes fit memory stores (beta), which are collections of text documents that persist across sessions, but one session supports no more than 8 of them. Timing is fixed as well: every store has to appear in the `resources` array of the request that creates the session. Memory stores differ from file resources here, since adding one to a running session, or removing one from it, isn't supported.

The app should therefore ask which apiaries matter before it starts the session and attach up to 8 stores then. If the member needs a different set, the app creates a new session.